**Why each project may get a separate Claude Code config folder**

If Claude Code ends up with a different config folder for every project, the cause can be an unexpanded tilde. A `~` at the beginning of `CLAUDE_CONFIG_DIR` is not expanded, which produces exactly this outcome. On December 17, 2026, release 2.1.352 introduced a startup warning that flags a `CLAUDE_CONFIG_DIR` value starting that way.